**The `style` object of `$.theme.set`**

`style` is an object that a Claude Code mod passes to `$.theme.set` to give messages in the Desktop app's Code tab their own bubbles, font, and text size. A mod is a plugin with a manifest, a `hooks.json`, and a code file. The JavaScript call looks like this:

```javascript
await $.theme.set({ style })
```

It requires Claude Code v2.1.329 or later in the Code tab, so check the version there first. The terminal, the VS Code extension, and the mobile app display messages without the style.